**`cacheScope` must match across MCP list pages**

`cacheScope` is the Model Context Protocol (MCP) field that says who may cache a response, with the value `"public"` or `"private"`. The 2026-07-28 specification requires (MUST) that a server apply the same `cacheScope` to every response page of a given list request. If the first page of a `tools/list` response is `"private"`, each later page of that request MUST be `"private"` too:

```
page 1: { tools: [...], ttlMs: 300000, cacheScope: "private" }
page 2: { tools: [...], ttlMs: 300000, cacheScope: "private" }
```

The freshness field `ttlMs`, by contrast, may differ between pages.